The QSS monitoring use case in the partner-built Zoom plugin for Claude sets up Zoom QSS (Quality of Service Subscription) in three steps. First, enable QSS by contacting Zoom sales to add it to the account. Second, configure webhooks by subscribing to QSS events in the app's Event Subscriptions. Third, handle the events when they arrive at the webhook endpoint.